"Organize these papers," a policy researcher typed after attaching his reading on congestion pricing to a Claude conversation. He got back tidy headings by subject, much like his existing folders, with no hint of who was arguing against whom.

The wording of the prompt shapes the kind of literature map Claude draws. A plain request to organize papers tends to produce a topic tree. Asking who is agreeing with whom and where the disagreements are tells Claude to cluster by argument, and that is what yields tension lines, the links marking where camps disagree.

He tries again with this prompt:

```
Map out who's actually agreeing with who in these papers
and where the real disagreements are.
```

This phrasing produces a map of the debate, with papers grouped by claim. He still checks the groupings against his own understanding, since they are Claude's interpretation.